**What is Anthropic actually trying to get out of its model safety bounty? Just a pile of jailbreak prompts?**

Collecting jailbreaks is one of three stated aims of Anthropic's Model Safety Bug Bounty Program, which runs on HackerOne. The first is to find universal jailbreaks, meaning techniques that reliably produce policy-violating output regardless of the prompt, in Anthropic's deployed systems that carry ASL-3 protections. The second is to get a continuous assessment of how effective Anthropic's safeguards are, which fits the Program being ongoing. The third is to test whether Anthropic's own monitoring systems can detect vulnerabilities. The jailbreaks in scope are biological ones that defeat the Constitutional Classifiers.